**Q: If I remember correctly, text inside a tracked deletion in Word XML can't stay in a normal `<w:t>` element. Is that so?**

That's correct. Inside `<w:del>`, the text element is `<w:delText>` rather than `<w:t>`. Anthropic's docx skill describes tracked changes as wrappers around runs (the `<w:r>` elements that hold text): `<w:ins>` marks an insertion and `<w:del>` marks a deletion. Either wrapper carries three attributes, `w:id`, `w:author` and `w:date`. With placeholder values, a deleted run has this shape:

```xml
<w:del w:id=".." w:author=".." w:date=".."><w:r><w:delText>..</w:delText></w:r></w:del>
```